"Claude for Financial Advisors: Your Cowork Security and Compliance Questions, Answered" is the title of a webinar that Anthropic scheduled for October 20, 2026 at 9:00 AM PT. Its intended audience was wealth management firms whose advisors want to use Claude for Financial Advisors. As the title indicates, the session was set up to address the security and compliance questions such firms have about Cowork.